A volunteer who codes for a community quiz night wants his Windows scoreboard to show who answered in the meeting's text panel, what they wrote, and whether it went to everyone or privately. He receives a message object and wonders what he can read from it.

A Zoom Meeting SDK `IChatMsgInfo` object carries those details. `GetSenderUserId()` gives the sender's ID as an unsigned int, and `GetSenderDisplayName()` gives the sender's name. `GetContent()` gives the message text. `GetChatMessageType()` returns an `SDKChatMessageType`, with values such as `SDKChatMessageType_To_All` and `SDKChatMessageType_To_Individual`. The Windows chat example in the Zoom plugin for Claude (anthropics/knowledge-work-plugins) reads all four inside `onChatMsgNotification`, the new-message callback, where `chatMsg` is the `IChatMsgInfo*` argument:

```cpp
unsigned int senderId = chatMsg->GetSenderUserId();
const zchar_t* senderName = chatMsg->GetSenderDisplayName();
const zchar_t* msgContent = chatMsg->GetContent();
SDKChatMessageType msgType = chatMsg->GetChatMessageType();
```